**Q: We maintain both WinForms and WPF clients and are adding Zoom Video SDK support. Which interop techniques should the team read up on for each?**

The video-sdk/windows skill in the Zoom plugin splits them by framework. For a WinForms app on the Zoom Video SDK for Windows, it names three C++/CLI patterns: gcroot, which keeps the garbage collector from collecting managed references held in native code; the Finalizer, used in cleanup; and LockBits, used for image manipulation. Its production concerns for WinForms are IDisposable and thread safety. On the WPF side, the extra job is converting a Bitmap to a BitmapSource, and the skill names Freeze() and Dispatcher for that step, Dispatcher being WPF's thread marshaling mechanism.